**Q: Why does the TRES Finance ASC 845 skill update swap legs one by one? With a whole month of swaps, I'd have expected a single bulk call.**

The reason is locked periods. In the TRES Finance plugin for Claude Code, `tres-asc845-swap-reprice-skill` tells Claude to execute `setManualFiatValue` one subtransaction at a time rather than in a batch, so that locked-period errors can be handled gracefully. `setManualFiatValue` is the GraphQL mutation that sets a new fiat value on an inflow subtransaction, and Claude runs it only after you confirm the plan. A subtransaction in a locked period needs that period unlocked before the change is applied. The skill does allow `setBatchManualFiatValue` when speed is preferred, but only for groups of subtransactions that should share the same unit price.